**Design note: what an Anthropic SDK span carries**

A team adopting OpenTelemetry tracing in the Anthropic SDK has three settings that shape the contents of each span. This note records how they work.

**Content mode.** Out of the box, `traces.content_mode` is `metadata_only`. Prompts and responses are included once the mode is `content`, set in code or with `ANTHROPIC_OPEN_TELEMETRY_TRACES_CONTENT_MODE=content`.

**Content limit.** Every span has a cap on content, 0.75 MB unless changed. The option is `traces.max_content_bytes`, and its variable is `ANTHROPIC_OPEN_TELEMETRY_TRACES_MAX_CONTENT_BYTES`.

**Conversation ID.** To tie several calls together as one conversation, set `conversation_id`, which the SDK records as `gen_ai.conversation.id`. Its default is none. Staying in `metadata_only` does not hide it, since the ID is exported under either mode. For that reason it must be free of secrets and personal data. A value such as `conv_42` fits.

Teams working in several languages need the spelling for each SDK:

| Python | TypeScript, Java, PHP | C# | Go | Rust |
| --- | --- | --- | --- | --- |
| `traces.content_mode` | `traces.contentMode` | `Traces.ContentMode` | `option.WithOpenTelemetryTracesContentMode()` | `Traces::content_mode()` |
| `traces.max_content_bytes` | `traces.maxContentBytes` | `Traces.MaxContentBytes` | `option.WithOpenTelemetryTracesMaxContentBytes()` | `Traces::max_content_bytes()` |
| `conversation_id` | `conversationId` | `ConversationId` | `option.WithOpenTelemetryConversationID()` | `.conversation_id()` |

**Where each value lives.** Content mode and the content limit may come from code or from the environment, as may propagation and the switch that turns spans off. The conversation ID has no environment variable and is assigned in code, a trait it shares with `tracer_provider`, the option that picks which span-creating provider receives the SDK's output.